**Missing or private repositories in Validate Plugin Marketplace Repository**

Validate Plugin Marketplace Repository, the Plugins API endpoint that Claude Enterprise organizations use to check whether a marketplace on GitHub would synchronize into claude.ai, does not refuse a repository it cannot read. If the repository is missing, is private, or lacks the requested branch or commit, the endpoint still responds with a validation report, and that report has `valid: false`. These cases are not returned as errors.